Automated cost search gave mixed results on the tau2-bench retail benchmark, where Anthropic tested earlier Claude models. A search starting at the lower-cost model's default effort retained no change. Another got cheaper through reduced effort and a lower model tier, gained nothing lasting from prompt edits, and ended under its own stricter pass-rate floor. Both used `/claude-api hillclimb`. Caching had a clearer outcome: cost per task fell, with a pass-rate dip smaller than run-to-run variation. Those cache breakpoints came from `/claude-api cost-optimize`, the other command of the Claude API skill in Claude Code.